**Q: I added `BetaAutoResumeMiddleware` to my Anthropic Python client and figured it covers every call the client makes, batches included. Is that so?**

No. The middleware, which finishes turns that stop early by sending another request, leaves three kinds of call alone:

- requests that set `thread` themselves
- `count_tokens()`
- batches

Since it doesn't apply to them, you can't rely on it for the related beta either. If one of these calls needs the `resumption-2026-10-08` beta, pass that beta name yourself in the call's `betas` parameter.

Note the difference between setting `thread` on a request and using a message thread (beta) from `client.beta.messages.thread(...)`. The latter does resume its turns, within the limits you gave the middleware.